**Q: For agent workloads specifically, what does Claude Fable 5 do better than Claude Opus 4.8?**

Two improvements stand out. One is long-horizon autonomy: Claude Fable 5 keeps producing useful output over extended periods and completes goal-directed runs that span multiple days, retaining its instructions well across long, complex tasks.

The other is delegation and collaboration. Subagents are helper agents that receive pieces of a larger job, and Claude Fable 5 is significantly more dependable than Claude Opus 4.8 at dispatching them in parallel and sustaining them. It also reliably manages ongoing communication, both with subagents that run for a long time and with peer agents.